Priya wants a single hoodie as a farewell present for a colleague. She can't decide between two colors or where the team emblem should sit, and she worries that a print shop would make her buy a whole box.

The Fourthwall plugin for Claude, which makes custom apparel and merch inside the chat, addresses both concerns. Its marketplace listing says users type their ideas and get live previews for different colors and design placements, so Priya can compare her options on screen before committing. Ordering comes afterward, once she is happy with the look. On quantity, the listing states "No minimums required," which means that by Fourthwall's account she does not have to reach a set number of items to place her order.